CMEK encryption operations on Claude Platform and Claude Enterprise are all processed by Anthropic in US regions. With CMEK (customer-managed encryption keys), your own key wraps the data keys that encrypt your stored data. That key is not required to be in the US. Keeping it in another part of the world is allowed and costs some latency.